**Questions and answers: access and permissions in the Planday integration for Claude**

*What is being connected?*
The integration joins Claude directly to a user's Planday account. It appears in the Claude marketplace at claude.com as "Manage Planday scheduling", and its subject matter is scheduling, shifts and team absences, all managed through natural conversation.

*What is its release status?*
It is offered as early access.

*How does a user sign in?*
The marketplace listing says the user connects securely with the standard Planday login.

*Does anything need to be configured?*
The listing states that zero configuration is required.

*Which permissions apply once the account is connected?*
The existing ones apply. According to the listing, under its heading "Enterprise-Grade Security & Permissions", every action respects the user permissions already held in Planday.

*How do managers and employees differ?*
Managers access only manager-level data. Employees see only their own information. Two people from the same team can therefore have different reach through Claude, because their roles in Planday differ.

*Can a conversation with Claude reveal more than the Planday app would?*
The listing says it does not. In its words, "No data is surfaced that would not normally be available to you inside the Planday app." What a person can normally see in the app marks the limit of what the integration shows that person.